**Q: New to this. How would I ask Claude which of our companies could break their loan terms if earnings drop?**

That is a covenant breach risk assessment. Claude Academy's Databricks tutorial shows this prompt for a private equity firm that has connected Claude to its workspace through the Databricks connectors:

```
If we see a 15-25% EBITDA decline across the portfolio, which companies risk covenant breaches? What actions should we take?
```

The prompt sets a range for the decline, applies it to the whole portfolio, and asks for both the at-risk companies and the actions to take. Claude might respond with a breach risk analysis organized by company and scenario, so you can read how each company fares under each decline level.